Because designing no longer needs a site of its own, Anthropic shut down a standalone site on December 14, 2026. Its design product, Claude Design, had been built into Claude, so a user could move from an idea to a design in one conversation. Visiting the old address now opens Claude. The site that closed was claude.ai/design.